Browsing the ACME catalog and using the merchant portal's widgets need no API key in the anthropics/commerce-agents retail example. Chatting with the agents is different, because chat depends on a key being available either from the environment or from the repo-root `.env` file. The variable that holds it is `ANTHROPIC_API_KEY`.